An `[UNCERTAIN]` tag on a predicted question tells a law student that the question rests on case details Claude isn't sure of. The tag comes into play when the student has given nothing but a case name, and it is paired with a strong recommendation to paste in the case or the casebook treatment beforehand. With the text or excerpts in hand, predictions are drawn from the real wording and made confidently. These rules come from `/law-student:cold-call-prep`, a skill in Anthropic's anthropics/claude-for-legal repository.